"Permissions" is where a user revokes a custom Claude iOS widget's access to a connected app or to Claude (custom widgets are in beta on Pro, Max, and Ultra). Open the widget in Artifacts, tap "···," then "Permissions," and turn off the switch; for a connected app, tap "Pause widget and delete data." On the web, use the title's menu, then "Details," then "Permissions." The widget stops at once on that device, and on others when it next tries the app or Claude or when the Claude app opens. It then says "Update in Claude." Revoking a connected app also costs the widget its saved data.